A shipment-tracking worker starts a browsing agent for every parcel, and its cleanup line sits at the bottom of the function, where any error skips it. The browser toolset class on Claude Platform, in beta in the Python and TypeScript SDKs, has a standard way to tie cleanup to the run. Suppose `MyBrowser` is your driver, a subclass of `BetaAbstractBrowserToolset20260801`, `backend` is your wrapper around a browser automation library, and the URL policy is your check on `navigate`.

Python uses the toolset as a context manager:

```python
with MyBrowser(backend, url_policy=url_policy) as browser:
    ...  # run the loop here
```

TypeScript constructs it and closes it in `finally`:

```typescript
const browser = new MyBrowser(backend, { urlPolicy });
try {
  // run the loop here
} finally {
  await browser.close();
}
```

Keep all calls inside that scope, because a call after `close` raises `ToolsetUsageError`.